# Memo to the product team: what Linked billing would and wouldn't cover

Most of our users already hold a Claude organization on Claude Platform, which is the audience that Linked billing is made for. With it, those customers would pay for the Claude usage inside our product through their own organization. We qualify to offer it only while our organization pays Anthropic directly, either with prepaid credits or on invoiced billing.

**What we would build on.** The feature belongs to Claude Platform OAuth, so we register an OAuth app for the product, and every customer links their organization to it a single time. Claude Platform OAuth is a Beta Service: prerelease software under our agreement with Anthropic and the Service Specific Terms. Its endpoints, parameters and behavior can change, and it might not be suitable for production use.

**Costs that stay with us.** Some requests can't be charged to a customer, and we serve those by paying for them. They include requests to Message Batches or Claude Managed Agents, and requests for a customer whose organization isn't eligible, such as one billed through the AWS, Google Cloud or Azure marketplace.

**Model coverage on the Claude API.**

- Fable: `claude-fable-5-2`, `claude-fable-5-1`, `claude-fable-5`
- Mythos: `claude-mythos-5-2`, `claude-mythos-5-1`, `claude-mythos-5`, `claude-mythos-preview`
- Opus: `claude-opus-5-6`, `claude-opus-5-5`, `claude-opus-5`, `claude-opus-4-8`, `claude-opus-4-7`, `claude-opus-4-6`, `claude-opus-4-5-20251101`
- Sonnet: `claude-sonnet-5-6`, `claude-sonnet-5-5`, `claude-sonnet-5`, `claude-sonnet-4-6`
- Haiku: `claude-haiku-5-5`, `claude-haiku-4-5-20251001`

Please compare that list with the models that each of our features calls.